**Download File across four platforms**

Download File, from the beta Files API, has curl examples for the Claude API, Claude Platform on AWS, Google Cloud (Anthropic managed) and Microsoft Foundry. Every URL ends in `/v1/files/{file_id}/content`, and every example sends `anthropic-version: 2026-10-21`. The base URL and authentication differ:

- Claude API: `api.anthropic.com`, API key as bearer token
- Claude Platform on AWS: `aws-external-anthropic.$AWS_REGION.api.aws`, SigV4 signing with session token and workspace ID headers
- Google Cloud (Anthropic managed): `claude.googleapis.com`, gcloud access token as bearer token
- Microsoft Foundry: `$ANTHROPIC_FOUNDRY_RESOURCE.services.ai.azure.com/anthropic`, `api-key` header